**Q: If I reload the VS Code window while Claude Code is in the middle of something, do I have to tell it to pick up again?**

By default, no. The Claude Code VS Code extension has a setting named `claudeCode.continueAfterReload`, which is `true` unless you change it. After a window reload, Claude continues the step that was interrupted in the restored session.

The setting requires extension v2.1.274 or later. If you don't want Claude to carry on with the interrupted step automatically after a reload, search VS Code's settings for `claudeCode.continueAfterReload` and uncheck it.